**Three steps in Anthropic's retail AI guide: what are they?**

Anthropic's Enterprise AI Transformation Guide for Retail, addressed to organizations planning their 2026 priorities, covers three steps that Anthropic calls essential:

1. An organization lays its foundation through stakeholder alignment and governance.
2. It launches carefully selected pilots, starting with lower-risk applications.
3. It scales what works while building organizational capability.

Anthropic presents these as the steps that separate the AI leaders pulling ahead from the laggards, based on its work with organizations seeing measurable return on investment.